Logging tool calls, gathering the text an agent writes, and failing loudly on an error can all happen in one pass over a Python Claude Agent SDK message stream. Tool calls appear as `ToolUseBlock` items and text as `TextBlock` items inside the `content` of an `AssistantMessage`, while a failure shows up as `is_error` on the `ResultMessage`.

```python
final = ""
async for msg in stream:
    if isinstance(msg, AssistantMessage):
        for block in msg.content:
            if isinstance(block, ToolUseBlock):
                print(block.name, block.input)
            elif isinstance(block, TextBlock):
                final += block.text
    elif isinstance(msg, ResultMessage) and msg.is_error:
        raise RuntimeError(msg.result)
```

The April 2026 Claude Cookbook vulnerability detection notebook wraps this pattern in a function named `collect`.